**Q: Our users like seeing progress, so we want richer updates from our Claude Opus 5 agent, in our own style. I've been writing a list of "don't" rules. Is that the best approach?**

Positive examples tend to work better. With Claude Opus 5, examples of the communication style you want are generally more effective than instructions about what not to do.

To get more narration or a different style, explicitly describe what updates should look like and provide examples. This is the same lever used to reduce narration, applied in the other direction. You might say when an update should appear during a task and what it should contain, then include a few sample updates written in your product's voice.